**Code review: keep-tail compaction in a Python harness for Claude Fable 5.1**

The harness calls the Claude API and compacts on the client, keeping recent turns verbatim after a summary. Claude Fable 5.1 has preserved thinking, meaning each `thinking` block is checked against the messages before it. The submitted code:

```python
messages = [summary_message] + history[-6:]
```

**Comment 1: the tail still carries thinking.** Those blocks were produced under the uncompacted history and now follow a summary, so they fail. Remove `thinking` and `redacted_thinking` blocks from the retained turns, and leave text and tool calls in place:

```python
def strip_retained(turns):
    return [
        {**m, "content": [b for b in m["content"]
                          if b["type"] not in ("thinking", "redacted_thinking")]}
        if m["role"] == "assistant" and isinstance(m["content"], list) else m
        for m in turns
    ]
```

**Comment 2: make the strip repeatable.** It must follow deterministically from the stored compacted transcript: any assistant turn older than the compaction boundary is sent without thinking. Later requests, including those after a restart, then carry identical bytes. This harness rebuilds `history` from a database that still contains the thinking, so it needs a recorded marker for the boundary. Without one, stripped blocks can come back, and restoring a removed block invalidates the thinking generated during its absence.

**Comment 3: guard the timing.** Nothing stops this line from running while a `tool_use` awaits its `tool_result`. Compaction must never happen mid tool round, since that assistant turn goes back with its thinking untouched.

**Comment 4: note the cost.** A rolling keep-last-N design loses the tail's thinking at every compaction.